**Q: The autocomplete request examples I've seen for MCP contain just `ref` and `argument`. Since these calls fire constantly while someone types, I figure the metadata can be skipped. Right?**

That is a misreading of abbreviated examples. In the Model Context Protocol (MCP) 2026-07-28 specification, every request MUST include the required `_meta` fields, and `completion/complete`, the method that fetches argument suggestions, is no exception. Examples drop `_meta` only for brevity. The `_meta` request metadata covers three keys: `io.modelcontextprotocol/protocolVersion`, `io.modelcontextprotocol/clientInfo` and `io.modelcontextprotocol/clientCapabilities`. If the volume of calls worries you, the recommended remedy is for the client to debounce rapid completion requests.